**Q: If I disable the nested-session tools in Claude Desktop on 3P, can't a user just ask Claude to start one anyway? What about a session that's already nested?**

Neither route works. A nested session is a separate session that Claude starts for a task in Code, the embedded Claude Code interface of Claude Desktop on third-party (3P). After you list `mcp__ccd_session__start_session` and `mcp__ccd_session__hand_off_to_session` in `disabledBuiltinTools`, Claude has no way to start one. An explicit request from the user doesn't change that, and Claude can't start a further nested session from inside an existing one either. Include both names in `disabledBuiltinTools`, and add them in the place that your devices get their configuration from.